**Q: The Claude API rejected my workspace call and said something about storage and a profile not matching. How can I tell which setting is at fault?**

That error is `storage_profile_mismatch`, which the Claude platform Workspaces API returns with HTTP status 400 when a Workspace's storage and its user profile don't match. The rule is that the Workspace and its storage must have the same user profile, or both must have none.

To find the setting, read the error's `details`, a `StorageProfileMismatchErrorDetails` object with two fields. The `error_code` field holds `"storage_profile_mismatch"`, and `field` is a string naming the storage setting that doesn't match the Workspace's user profile.